Productive's Claude connector includes a docs capability and a reporting capability. For docs, it can create, edit and delete pages and comments in the user's workspace. For reporting, it can query reports across five areas: budgets, time, financials, projects and people. Productive is an agency management platform listed on the Claude marketplace.